**Decision guide: which rules apply to your Claude account at a university?**

Start by identifying the product, because Anthropic treats commercial and consumer products differently.

**Is the account on Claude Free, Pro or Max?** Then it is a consumer product, even when it is used with Claude Code, and the rest of this guide does not describe it.

**Is the account associated with your university's Claude for Education partnership?** Then it is Claude for Education, a commercial product like Claude for Work and the Anthropic API. Match your question to one of the cases below.

- *You want the terms that govern the account.* The agreement between Anthropic and your university governs use of a Claude for Education plan account. Your Claude for Education administrator is the contact for its details.
- *You are about to rely on the Anthropic Consumer Terms of Service.* Those terms do not apply to use of the Claude for Education plan where Anthropic acts as the data processor.
- *You are reading Anthropic's Privacy Policy.* Its relevance depends on Anthropic's role. The policy describes how Anthropic collects, uses and shares personal information when acting as a data controller in providing the Claude services to your university. Where Anthropic acts as the data processor for the Claude for Education plan, the policy does not apply.
- *You want to know what your institution permits.* Your university may have internal policies of its own on using Claude for Education, and those are the place to look for guidance.